You may send a conversation that includes lengthy reasoning from several earlier Claude replies and find that this reasoning adds zero to the input token count. That happens when the chosen model retains thinking from the last turn only. In that case the Claude API removes the `thinking` blocks of previous assistant turns, so they are left out of the total. Reasoning that belongs to the current assistant turn is still included. The `messages/count_tokens` endpoint reflects this stripping in the `input_tokens` estimate that it returns for such a model.